An auto repair shop moved across town, and the owner updated his website. An AI assistant still tells drivers the old address, and he can't see why.

The cause may lie outside his site. According to the audit checklist of the seo-ai-visibility skill in Anthropic's Small Business plugin, mismatched details across listings are one of the most common causes of a business being described wrong by both search and assistants.

The checklist has four off-site checks. The Google Business Profile should be claimed and complete, with correct hours and the right categories. Industry directories matter because they are trade-specific listings that assistants and search both read. Review platforms are judged on presence and recency, not just star count. Local citations, meaning mentions of the business on other sites, should carry a name, address and phone that match the website exactly.